**Q: Config for running prettier only after Claude Code edits a file?**

Put a `PostToolUse` hook in a settings file such as `~/.claude/settings.json` and give it the matcher `"Edit|Write"`:

```json
{
  "hooks": {
    "PostToolUse": [
      {
        "matcher": "Edit|Write",
        "hooks": [
          { "type": "command", "command": "prettier --write ..." }
        ]
      }
    ]
  }
}
```

The matcher is the filter that decides which tool calls trigger the hook. With this value, Claude Code runs the command only when Claude uses the `Edit` tool or the `Write` tool. Calls to `Bash`, `Read` or any other tool leave it idle. One consequence to keep in mind is that Claude can also create or change files through shell commands, and this matcher doesn't fire for those changes.